An older version of Claude Code may have left a color theme choice or a terminal progress bar preference in `~/.claude.json`, and such a value can still take effect. It counts only when no settings file defines the same key. The keys in question are `theme` and `terminalProgressBarEnabled`. Writing either one in a settings file such as `~/.claude/settings.json` means the old value for that key no longer applies:

```json
{
  "theme": "dark",
  "terminalProgressBarEnabled": true
}
```